**Common mix-ups: assuming one cloud means one fallback credit setup**

Fallback credit (beta, Messages API) makes a retry on another model cheaper after a refusal, using a token that the refusal returns. Google Cloud and Microsoft Foundry each come in two offerings, and the two clouds split along different lines.

**Mix-up: "Google Cloud has one list of beta headers."**
The list follows whoever manages the offering. Claude Models on Google Cloud (Anthropic managed) matches the Claude API, with `fallback-credit-2026-07-01`, `server-side-fallback-2026-07-01`, `fallback-credit-2026-06-01` and `server-side-fallback-2026-06-01`. Claude Models on Google Cloud (Google managed) matches Amazon Bedrock, with only `fallback-credit-2026-07-01` or `fallback-credit-2026-06-01`. Both Google Cloud offerings list the same ten models.

**Mix-up: "Microsoft Foundry has one list of models."**
Microsoft Foundry (hosted on Anthropic) lists ten models for fallback credit, and Microsoft Foundry (hosted on Azure) lists four. Absent from the shorter list are Claude Opus 5.6, two Mythos models (Claude Mythos 5.2 and Claude Mythos 5.1) and three Fable models (Claude Fable 5.2, Claude Fable 5.1 and Claude Fable 5).

**Mix-up: "If one 5.6 model is there, the other is too."**
Version numbers do not carry across families. On Microsoft Foundry (hosted on Azure), Claude Sonnet 5.6 is listed for fallback credit and Claude Opus 5.6 is not.

In short, the Google Cloud offerings differ in headers, and the Microsoft Foundry offerings differ in models.